A freelance video editor has a portrait photo, two product shots, a voice sample and a short clip, and she wants to know how to point at each file from inside her prompt. In the QuickDesign CLI, as documented by the QuickDesign skill of the quickdesign plugin (anthropics/claude-plugins-community), Seedance 2.0 Reference-to-Video reads its inputs as positional labels. Each file is passed by URL or path, and the label number follows its position.

- `--reference-image <url|path>` is repeatable and yields `@Image1`, `@Image2` and onward.
- `--reference-audio <url|path>` is repeatable up to a maximum of 3, yielding `@Audio1`, `@Audio2` and `@Audio3`.
- `--reference-video <url|path>` is repeatable and yields `@Video1`, `@Video2` and onward.

If she passes the portrait first and the product shots next, the portrait is `@Image1` and the products are `@Image2` and `@Image3`. Her voice sample becomes `@Audio1` and her clip `@Video1`.